**How to get from setup to a first morning with the Greenhouse plugin for Claude**

These steps follow the skill descriptions in the Greenhouse plugin's Claude marketplace listing. That listing also states that Greenhouse MCP (Model Context Protocol) is in open beta.

1. **Set up the plugin with configure.** The configure skill checks the connection and matches your Greenhouse user. It also lists your open reqs, meaning the job requisitions you are hiring for.

2. **Read the access results.** Configure shows which skills your MCP access unlocks and which scopes a Site Admin must add. A scope is a grant of access, and adding the ones that configure names is the Site Admin's task.

3. **Get the morning brief with daily-brief.** This skill builds a recruiter's brief from Greenhouse applications and scorecards and shows it as a page. Look there for decisions waiting, scorecards that were started but not submitted, quiet candidates and new candidates. Each req also gets a status word.

4. **Look ahead with interview-week.** This skill shows the interview calendar from Greenhouse for a recruiter or a coordinator. It covers the next 7 days, arranged by day and time. Each entry gives the candidate, req, interview and status, and the calendar shows who is on each panel.

Steps 3 and 4 answer different questions. Daily-brief reports the state of applications and scorecards that morning, while interview-week lays out the interviews scheduled over the coming 7 days.